**`anthropic-federation-rule-id` in scan-plugins**

`anthropic-federation-rule-id` is an input of the `scan-plugins` action in anthropics/claude-plugins-community. It holds a Workload Identity Federation rule ID of the form `fdrl_...`. Once it is set, the action mints a GitHub OIDC token and exchanges it, so no static key is needed. The calling job must grant `permissions: id-token: write`, and two more inputs become required: `anthropic-organization-id` (the org UUID) and `anthropic-service-account-id` (`svac_...`).

```yaml
        with:
          anthropic-federation-rule-id: fdrl_...
          anthropic-organization-id: <org-uuid>
          anthropic-service-account-id: svac_...
```